How many tokens did a model request in a Claude Managed Agents session read from cache, and how many did it generate? The platform answers with `cache_read_input_tokens` and `output_tokens`, reported together with `input_tokens` and `cache_creation_input_tokens`. A sample payload shows 6656 cache-read tokens, 3571 input tokens, 727 output tokens and 0 cache-creation tokens. These counts serve cost and efficiency analysis. They sit in the `model_usage` object of the `span.model_request_end` event, which also includes the fields `is_error` and `model_request_start_id`.